Customized guidance on how a job is best done, such as a team's preferred way to structure code reviews, has a dedicated home in the configuration of a Claude Managed Agents agent. Best-practices context of this kind reaches the agent through progressive disclosure. To provide it, fill the `skills` array when calling `agents.create()`; an agent can be created without the array, and the maximum is 500 entries.